`graph_client_id` in a Claude for M365 manifest moves every Microsoft Entra sign-in to your own application, which affects two kinds of configuration. Extension attributes written for Anthropic's Entra application stop reaching the add-in, so they have to be configured again on your application. A bootstrap endpoint, the service that returns per-user configuration to the add-in, sees a different token audience: your application ID, or, when `entra_scope` is set, the API that it names.